**Tool output costs budget even though Claude did not write it**

Suppose a client runs `npm audit`, gets 2,800 tokens of output and returns them to a supported model such as `claude-opus-5-6`, which then produces 4,000 tokens of thinking and another tool call. That request lowers the turn's token countdown by 6,800, since the tool output is new to the model. The output arrives in a `tool_result` block, and the countdown belongs to `task_budget`, the advisory allowance in `output_config`. This Claude API feature is in beta and uses the `task-budgets-2026-03-13` header.